**My agent's history is getting long. How do I shrink it on Claude Opus 5.6 without losing the reasoning from the last few turns?**

Have the Claude API write the summary for you with on-demand compaction. Claude Opus 5.6 is a model with preserved thinking, so a thinking block stays valid only while the content before it matches what you sent earlier. On-demand compaction lets recent turns keep their thinking, provided you meet its conditions for kept thinking.

The API returns a compaction block. On the next request, make that block the start of `messages`, delete the messages it summarizes, and follow it with the recent turns you are keeping. The same approach applies to the other Claude models with preserved thinking.